**Design note: combining server-side fallback with Resumable Messages**

This note covers a client that uses server-side fallback on the Claude API and also enables Resumable Messages, a beta feature under the `resumption-2026-10-08` header. In this combination, the Resumable Messages rules override the general refusals and fallback rules where they differ, and the resumption token takes the place of the fallback credit token with identical credit.

**Response content.** After a fallback, `content` still holds the complete blocks that the refusing model produced. An incomplete block is not kept, so the client's display must drop it.

**Streaming.** The client tracks blocks by `index`. A block that closes with `incomplete: true` is left out, and the `fallback` block reuses its `index`. Storage keyed on `index` therefore has to let the `fallback` block replace the discarded one.

**Tool calls.** A refusal that occurs inside a tool call can fall back, so the tool-handling path must expect fallbacks too.

**Paused turns.** To resume, the client sends the same `model` and the same `fallbacks` as before. Whichever model paused is the one that continues, and that includes the fallback model. The client does not rewrite `model` to name the fallback model.

**Message threads.** A thread doesn't store a response that the fallback model wrote. Should that response pause, the client resumes using its token together with the full conversation, so the client keeps its own copy of the conversation.